**Q: My plugin bundles a few helper executables, and we'll distribute it through claude.ai organization settings. Where do they go, and how do my hooks find them?**

Keep them in any directory other than a top-level `bin/`; `scripts/` is a good choice. By default, claude.ai rejects a plugin distributed through organization settings if it has a top-level `bin/` directory, on marketplace sync and on direct upload alike.

Reference each executable with this path pattern, replacing `<name>` with the file's name:

```
${CLAUDE_PLUGIN_ROOT}/scripts/<name>
```

That form works from the plugin's skills, its hooks, and its MCP server configs. If you're moving files out of `bin/`, update the references in all three places and delete the `bin/` directory before you distribute the plugin.